**What does the grader return in the Claude Cookbook RAG guide's end-to-end eval?**

In the Claude Cookbook's Retrieval Augmented Generation (RAG) guide, published July 2, 2024, the end-to-end evaluation uses a judge model. It compares each Generated Answer, which is the pipeline's output, with a reference called the Correct Answer. The recorded run used Claude 3.5 Sonnet as the judge and Claude 3 Haiku for generation. Each verdict comes back as XML-style tags:

```
<content>
<explanation>...</explanation>
<is_correct>true</is_correct>
</content>
```

The `explanation` tag holds the judge's written reasoning about how the two answers line up. The `is_correct` tag holds either `true` or `false`, so each question gets a binary outcome along with the reasoning behind it.